**Q: Am I right that the first version of the Zoom plugin's Team Chat skill docs already included a full chatbot setup example?**

Yes. The version history of `build-zoom-team-chat-app`, the Team Chat skill in the partner-built Zoom plugin of Anthropic's knowledge-work-plugins repository, lists v1.0, dated 2026-02-09, as the "Initial comprehensive documentation." That first release covered four things. It explained the core concepts of API selection, environment setup and webhooks. It included a complete chatbot setup example, the item you asked about. It also had a message cards reference and troubleshooting for common issues. API selection here means choosing between Zoom's Team Chat API, which sends messages as a user, and its Chatbot API, which sends them as a bot.